An analytics startup has an agent produce financial models and wants one log row per review round: the verdict, the reason and the tokens used.

In Claude Managed Agents (beta, header `managed-agents-2026-04-01`), `span.outcome_evaluation_end` supplies that row. It belongs to sessions with an outcome, a target result that a grader scores against a rubric. The event fires after the grader finishes one iteration, and also when the session is interrupted with an outcome active.

```json
{
  "type": "span.outcome_evaluation_end",
  "id": "sevt_01jkl...",
  "outcome_evaluation_start_id": "sevt_01def...",
  "outcome_id": "outc_01a...",
  "result": "satisfied",
  "explanation": "All 12 criteria met: ...",
  "iteration": 0,
  "usage": {
    "input_tokens": 2400,
    "output_tokens": 350,
    "cache_creation_input_tokens": 0,
    "cache_read_input_tokens": 1800
  },
  "processed_at": "2026-03-25T14:03:00Z"
}
```

The verdict is in `result`, the reason in `explanation`, and four token counts in `usage`. `outcome_evaluation_start_id` links back to the start event.